**The recorded marker for re-derived transcripts**

A recorded marker lets a harness strip the same thinking on every request when it rebuilds a compacted transcript from a store that still holds the original thinking. The need arises on Claude API models with preserved thinking, such as Claude Sonnet 5.5, when client-side compaction keeps recent turns verbatim and removes their thinking blocks. The stripped history has to be identical each time it is sent, and a store containing the unstripped turns cannot produce that result without the marker.